`refusal` is the Claude API `stop_reason` for a response that Claude declined for safety reasons. Such a response includes `stop_details`, an object with structured information about the refusal: a `category` and an `explanation`. The TypeScript pattern checks the stop reason and the presence of the object together before reading either field.

```typescript
if (response.stop_reason === "refusal" && response.stop_details) {
  console.log(`Category: ${response.stop_details.category}`);
  console.log(`Explanation: ${response.stop_details.explanation}`);
}
```